# How to run one service's bug stream through a Claude Code project

If you look after a service that produces a steady flow of bugs, stack traces, and review requests, a project gives you one place to send them. A project is an ongoing conversation where Claude coordinates related work through threads, each a session handling one piece of it. Projects are in public beta on Pro, Max, Ultra, Team, and Enterprise plans.

1. **Paste work in as it reaches you.** Drop a bug report, a stack trace, or a list of tasks into the project conversation. Claude either starts a thread for each piece of work or hands it to the thread already working in that area.

2. **Ask small questions in the same place.** Claude answers quick questions directly in the conversation.

3. **Record pitfalls.** After a fix turns up a trap, tell Claude to remember it. The pitfall goes into project memory and is there for the next fix.

4. **Handle the odd local task without leaving.** When one bug needs a local database or tool, ask Claude to run that task's thread on your computer. Files that exist only on your machine can be uploaded to the project.

5. **Check the Overview pane.** It tells you which threads finished, which pull requests await review, and which thread has a question for you. Threads that need you are listed under **Waiting on you**.

**When not to use this approach.** If every task for the service needs your machine (a local database, a device emulator, or an API behind your VPN), use a local session, or agent view to run several at once.